**Reusing generic tool result code for Claude's browser and computer tools**

Code that formats results for ordinary client tools needs two changes before it can answer computer use or browser use member calls in the Claude API. First, `document` and `search_result` blocks are not allowed: only `text` and `image` are, plus one `browser_state` block on browser use results, which is the sole block that tab-management members return. Second, the `tool_result` must carry the same `"computer"` or `"browser"` value that Claude's `tool_use` block carried, or it is rejected. That value goes in `toolset_name`.